**Q: My understanding is that a Claude skill only teaches a step-by-step workflow and nothing more. Is that right?**

No, workflows are only one of four things. The skill-creator guide in Anthropic's plugin-dev plugin (repository anthropics/claude-plugins-official) lists what skills provide:

1. **Specialized workflows:** multi-step procedures for specific domains.
2. **Tool integrations:** instructions for working with specific file formats or APIs.
3. **Domain expertise:** company-specific knowledge, schemas and business logic.
4. **Bundled resources:** scripts, references and assets for complex and repetitive tasks.

So besides a procedure, a skill can explain how to handle a file format, carry a company's schemas, or ship files that support repetitive work.